API keys that already belong to a Claude Console Workspace don't need replacing after a zero data retention organization turns on 30-day data retention for that Workspace. Requests from those keys to Covered Models, the models that require 30-day retention such as Claude Fable 5.1, then succeed. One condition remains: the organization must already have access to the model.